How does an SDK program on your own computer get its Claude API credential once you have signed in with the `ant` CLI? It finds the stored access token by itself, provided you construct the client with an empty argument list. Sign in first:

```bash
ant auth login
```

Check your environment too, because a value in `ANTHROPIC_API_KEY` makes the SDK use that key and ignore the sign-in. Java developers get the automatic lookup by building the client with `fromEnv()`.